An equity researcher forecasting a trial asks how the drug will be described in the setup, since it has no sponsor code that she can find and it already appears in a public registry. In Anthropic's Clinical Trial Forecast skill, the forecast_scope.md prompt has Claude describe the drug under test in the `asset` field of project.json, using `name`, `code`, `developer`, `modality` and `stage` (for example "phase 3"). The `code` is a sponsor code, or "" when there is none, so hers can be left empty.

A `public` flag records whether the drug is treated as public. It is true for a drug named in a public registry record, which is the usual case and covers hers. Claude sets it false only if the person asks for the drug to be kept confidential.